The release checklist for a plant-identification field guide on `claude-opus-5-5` now has a ticked box: no errors, and no `prefix_binding_mismatch` entries. The Claude API adds that entry to `input_transformations` when a thinking block fails the prefix check, which compares the content before a block with what was there when Claude produced it. The product lead asks what the tick actually guarantees.

It shows that the blocks checked were valid in the sessions that ran, and nothing more. The result is no evidence at all when:

- the session contained no thinking blocks;
- the app's code strips all thinking, or the model doesn't have preserved thinking;
- the beta header `thinking-binding-controls-2026-08-01` wasn't sent, and the model might let failing blocks through without an error.

Before trusting the tick, the team should rule out each of those three conditions.